The build for a chess-coaching app went red after a routine minor update of the `Anthropic` NuGet package. The failing line called a helper that the developer had discovered by browsing the library's code on GitHub. It was marked public, and he had used it to get at response headers.

The Anthropic C# SDK's versioning policy permits this kind of break. Internals that are technically public but not intended or documented for external use may change incompatibly in a minor version, with no new major version. The fix is to move to the documented route for Claude API response headers, which is the `WithRawResponse` prefix:

```csharp
MessageCreateParams parameters = new()
{
    MaxTokens = 1024,
    Messages = [new UserMessageParam { Content = "Explain the Sicilian Defense" }],
    Model = Model.ClaudeOpus5_6,
};

var response = await client.WithRawResponse.Messages.Create(parameters);
var statusCode = response.StatusCode;
var headers = response.Headers;
```

Here `client` is an `AnthropicClient`.